**Questions and answers: building and auditing applications with the Pigment plugin**

*What does the Pigment plugin for Claude let a user do?*
It lets a user work in a Pigment workspace through natural language, both to analyze business data and to build planning models. Custom Pigment models, metrics and boards are among the things that can be built.

*Which skill applies when no application exists yet?*
The skill `building-a-full-application` is used when a complete Pigment application is built from scratch. It is labeled a planning skill.

*Is starting from scratch its only trigger?*
No. It is also used when a request spans multiple modeling phases.

*Which skill checks an application?*
That is `auditing-a-pigment-application`, an execution skill. It is used for an audit, a review or a health check of a Pigment application.

*What does the audit skill cover?*
Its description names three things: the structured audit checklist, the classification of severity, and the output format.

*What other skills come with the plugin?*
Besides `building-a-full-application` and `auditing-a-pigment-application`, the skills shown on the plugin's Claude marketplace listing include `building-pigment-frames`, `architecting-multi-application-solutions`, `analyzing-pigment-data` and `aggregating-view-data`.